**What role do I need to create user profiles on Claude Platform? I assumed it was admin-only.**

Admin isn't required. A user profile is the record that lets Anthropic tell one end customer's API traffic apart from the rest of yours, and the role needed to create or manage one depends on who owns the credential. If it belongs to a person, that person needs the developer, admin, owner, or primary owner role in the organization. If it belongs to a service account, the developer or admin role works, held in either the organization or the workspace.

Use an access token for the organization that serves your end customers, with the `workspace:developer` scope. You don't need an Admin API key.